An executive assistant arranged for her director's Monday Zoom call to be recorded, but the call has just been dropped from the calendar. She needs to see what recordings are lined up and stop this one. The Scriptivox plugin for Claude can send a bot to record Zoom, Google Meet, Teams or Webex calls, and its listed tools include several for meetings: open_meeting_bot, list_scheduled_meetings, cancel_scheduled_bot and get_meeting_participants. Going by the names, list_scheduled_meetings and cancel_scheduled_bot match her two needs. Scriptivox also lists three automation tools, create_automation, list_automations and get_automation_run, which complete the plugin's group of meeting and automation tools named in its Claude marketplace listing.